**How custom tools work in a self-hosted sandbox**

Claude Managed Agents, in beta under the header `managed-agents-2026-04-01`, lets an agent call tools that Anthropic does not execute. These are custom tools, and your own code runs them. The exchange consists of two events. When the agent wants the tool, it emits `agent.custom_tool_use`, and then it waits until a matching `user.custom_tool_result` arrives. The beta is offered on the Claude API and on Claude Platform on AWS.

With a self-hosted sandbox, the worker process that you already run can be the code that answers those calls. Its location determines what the tool can touch. The worker lives inside your sandbox, so a tool it serves can use the internal services, the credentials and the network egress that you set up for that sandbox. It gets no access beyond those. An order lookup against an internal fulfillment system works if the sandbox can reach that system, and it does not work otherwise.

Posting a result requires authorization, and the environment key supplies it. The worker host therefore does not need your Claude API key, which can be kept elsewhere.

A worker responds only to tools that were registered with it. Suppose the agent declares a tool that neither a worker nor a client serves. A call to that tool pauses the session with the stop reason `requires_action`, and the pause lasts until some code posts the result.